`IZoomVideoSDKDelegate` is the interface for event-driven features in the Zoom Video SDK for Windows, with 80+ callbacks. You implement a class that derives from it and overrides callbacks such as `onUserVideoStatusChanged`, then register an instance with `addListener`. Once the delegate is registered, events arrive automatically. The code below uses `...` as an abbreviation for the parameter list.

```cpp
class MyDelegate : public IZoomVideoSDKDelegate {
    void onUserVideoStatusChanged(...) override {
        // React to video status changes
    }
    // ... all 80+ callbacks
};

sdk->addListener(new MyDelegate());
```